Trying out a single hook script on sample input, ahead of deploying it to Claude Code, takes two files: the script itself and a JSON file of test input. The tool that accepts both is `test-hook.sh`, provided by the hook-development skill of the plugin-dev toolkit in anthropics/claude-plugins-official. Its usage line is `./test-hook.sh [options] <hook-script> <test-input.json>`, and a run with no options looks like this:

```bash
./test-hook.sh my-hook.sh test-input.json
```